**Q: I'm new to subsessions in the Zoom Video SDK for Web. How does my app pick up broadcast messages, and how does it learn that the subsession's state has moved on?**

Those are two separate events. `subsession-broadcast-message` fires when a broadcast message is received, and its payload is an object holding one string, `message`. `subsession-state-change` fires when the subsession state changes, and its payload is an object holding `status`, of type `SubsessionStatus`. Note that although the event name says "state", the field is called `status`.

```typescript
client.on('subsession-broadcast-message', (payload: {
  message: string;
}) => {});

client.on('subsession-state-change', (payload: {
  status: SubsessionStatus;
}) => {});
```